**Which service account a federation rule points to**

The service account behind a Claude API federation rule is reported by ID and by name. In the example response of Update Federation Rule, `service_account_id` is `svac_01SDCCSbTxrXDpWc1phhtcfK`, with the prefix `svac_`, `service_account_name` is `"service_account_name"`, and `type` is `"service_account"`. These three fields make up the `target` object of the returned `FederationRule`. A service account referenced in an update must exist in your organization, and an invalid reference is rejected with a 400 error.